The Models API answers questions about Claude Sonnet 5 programmatically: a program can query it for the model's limits and capabilities. The model's ID on the Claude API is `claude-sonnet-5`. For reference, the published specifications of Claude Sonnet 5 include a 1M-token context window, a 128K-token max output on the synchronous Messages API, and text and image input with text output.